# Dialogue: two engineers on a refused feature in a HIPAA-enabled organization

**Ines:** My Claude API request came back as a `400`:

```json
{
  "type": "error",
  "error": {
    "type": "invalid_request_error",
    "message": "The requested features are not available for HIPAA-configured organizations: code_execution."
  }
}
```

**Tomas:** In an organization with HIPAA readiness enabled, that means the request includes a feature that isn't eligible. The message ends with what was refused, here `code_execution`. Take it out and send the request again.

**Ines:** Suppose a job needs that feature and doesn't require HIPAA readiness.

**Tomas:** Then it runs in a separate organization.

**Ines:** Could I try every feature once and treat the ones without errors as covered?

**Tomas:** No. Success doesn't prove coverage, so this error isn't a dependable filter. The official source of truth is the signed Business Associate Agreement, the BAA.

**Ines:** What else do I read before protected health information goes through a feature?

**Tomas:** Three things. The HIPAA Implementation Guide shows covered features and details the configuration and compliance requirements. The feature eligibility table says whether each feature in it is eligible for HIPAA readiness. The PHI handling guidelines matter for features that limit where that information can appear.

**Ines:** Does that change for an organization whose agreement isn't the standard one?

**Tomas:** The checks are identical on either path. Only the setup differs. Eligible organizations can accept Anthropic's standard BAA in the Claude Console. One that requires a negotiated or custom BAA contacts the Anthropic sales team, and Anthropic both executes the agreement and enables HIPAA readiness.